# Troubleshooting: something in Claude Code is missing, off or ignored

Claude Code 2.1.326 (November 16, 2026) added several messages that explain why a session isn't doing what you configured. Match the symptom to the place to look.

**A feature seems to be switched off.** Run `/status`. This release added a row there that says when your provider, or an environment variable such as `DISABLE_TELEMETRY`, turns features off.

**MCP servers stopped loading partway through a session.** MCP servers are the external servers that `/mcp` lists. If an administrator added a `managed-mcp.json` file while your session was running, 2.1.326 added a message that explains why the servers stopped loading. A file added mid-session may apply at the next check, and open sessions must be restarted for it to apply in full.

**A tool rule passed on the command line doesn't seem to work.** Watch the start of the session. Claude Code gained a startup warning for any `--allowedTools`, `--disallowedTools` or `--tools` value containing an entry that doesn't look like a complete rule.

**A plugin's author or homepage isn't picked up.** Open `/plugin` or run `claude plugin list`. Both gained a note that appears when a malformed field in the plugin's `plugin.json`, such as `author` or `homepage`, is ignored.

**Some startup notices are hidden.** Press Ctrl+O, which 2.1.326 added as the way to show hidden startup notices.

If none of these messages appears where you expect it, run `claude --version` to confirm that you have 2.1.326 or later.